**Code review: Admin API fields for an Enterprise Frontier Safeguards workspace**

A company that offers Enterprise Frontier Safeguards (EFS) to its customers on Claude Platform is scripting workspace creation through the Admin API. The pull request lists three settings, with descriptions in place of real values:

| Field | Proposed value |
| --- | --- |
| `safeguards_storage` | bucket A |
| `transcripts_storage` | bucket B |
| `external_key_id` | the company's customer-managed key |

**Blocking: two buckets.** Point both storage fields at the same bucket. When `safeguards_storage` and `transcripts_storage` disagree, Safety Cases and Transcripts (readable copies of prompts and responses) might not arrive.

**Confirm first: the key.** `external_key_id` is needed only when a customer-managed key is used. Attaching one is permanent, so verify the choice before merging. The bucket is a commitment too: once it is attached, no other Anthropic organization can use it for customer-owned storage.

**Naming.** Field names vary by SDK language:

| API name | Java | PHP | C#, Go |
| --- | --- | --- | --- |
| `safeguards_storage` | `safeguardsStorage` | `safeguardsStorage` | `SafeguardsStorage` |
| `transcripts_storage` | `transcriptsStorage` | `transcriptsStorage` | `TranscriptsStorage` |
| `external_key_id` | `externalKeyId` | `externalKeyID` | `ExternalKeyID` |

Java and PHP match on the storage fields but capitalize the end of the key field differently.

**Missing: error handling.** If the request returns `baa_confirmation_required`, the script should tell the operator to create the workspace in the Claude Console. The Console is also the right place if the company needs approval of a user profile for its whole application, since the Console can request that approval.